# Archive or delete? Ending a session whose workflow runs may be unfinished

Both requests act on a whole Claude Managed Agents session (beta), and they differ in what you learn about its workflow runs, the background executions of programs that the agent wrote to run other agents.

| | Archive | Delete |
| --- | --- | --- |
| With a run open | Might return 400 or might succeed | Might return 400 or might succeed |
| After success | Each open run ends with `{"type": "stopped"}` | No `workflow_run` event reports the runs' end |

The 400 can come in any session status, and its `error.details.error_code` can be `"workflow_run_open"`.

**Reading the outcome after an archive.** The stream won't deliver the run's `workflow_run.status_ended`, nor the `workflow_run.phase_ended` of a phase left open. List the session's events to get them; runs have no list endpoint, and a reopened stream shows only events emitted after it connects. Filter with `types`, giving one entry for each event type, and pass `next_page` as `page` until it is missing or `null` (`None` in Python, `""` in Go).

**Avoiding the uncertainty.** Ask the agent to stop its runs, or wait for each one to end, and then send the archive or delete once the session is `idle`. An interrupt is no substitute. A run that pauses after `user.interrupt` stays open, and a paused run ends on its own only when its lifetime passes. That lifetime keeps counting during the pause, so the run can finish with `timeout_error`. A run that ends after an interrupt still emits `workflow_run.status_ended`, which gives your client an event to wait for.

**Choosing.** Archive when you want to read afterward how the open runs ended. If you plan to delete, collect each run's `result` beforehand.